Third-party websites, tools, and other integrations process data outside the scope of legacy zero data retention (Legacy ZDR), Anthropic's arrangement for not storing Claude API prompts and responses at rest. Some of these services may have similar offerings of their own. Because Legacy ZDR does not reach them, review the data handling practices of each service that an application uses.